**Q: Can I disable image results but leave normal Brave web search working?**

Yes. In Claude Desktop on third-party (3P), where Brave image search is available from version 20.10192.0, set `image_search` to `"blocked"` in the `toolPolicy` of the built-in `websearch` entry under `managedMcpServers`:

```json
{
  "managedMcpServers": [
    {
      "name": "Web search",
      "server": "websearch",
      "provider": "brave",
      "headersHelper": "/opt/org/bin/search-headers",
      "toolPolicy": { "image_search": "blocked" }
    }
  ]
}
```

This setting turns off only image search, so Claude can still run ordinary web searches. Adding `"WebSearch"` to `disabledBuiltinTools` is the wrong setting for this goal, because it blocks web search itself. The helper path shown is for macOS and Linux.